**Decision guide: seasonal ordering in the inventory-planner skill**

The inventory-planner skill, part of Anthropic's Small Business plugin, gives Claude rules for sizing a stock order around a season. They can be read as a series of questions.

**Does the sales history cover at least 400 days?** If so, a seasonal multiplier may be computed, because the data spans a full year with enough overlap to match the same weeks year over year. If not, no multiplier is computed and the owner is asked.

**Was the item out of stock in last year's comparison window?** Then last year's units understate demand, and a factor built on them would under-order this year. Claude reports the problem and leaves the factor unapplied.

**Has the owner named a date when the season ends?** The order is capped at the days remaining, with `sizing_velocity` as the sales rate used for sizing:

```
days_left       = season_end_date − expected_arrival_date
target_uncapped = (60 + lead_time_days) × sizing_velocity
target_capped   = days_left × sizing_velocity
```

Both targets are displayed, along with which one is being ordered. A few extra days past the end date can be carried at the owner's request, stated openly and never added silently.

**Will the season be over before the stock arrives?** No order is placed. Claude says this plainly and puts the item on the watch list for next season, decide-by date included.

**Is a known event coming?** Claude asks about and records a big job, contract or event that will draw down stock, a planned promotion or sale, an announced vendor price increase (sometimes a reason to buy early), and a vendor shutdown (lead times can double around it). Each becomes a one-time adjustment to specific items, labeled as owner-supplied.